**Where a rule's audience, claims and subject prefix appear**

Someone inspecting a workload identity federation rule in the Claude API will not find `subject_prefix`, `condition`, `audience` or `claims` at the top level of the JSON. All four are grouped one level down, and `claims` is itself a map whose values are strings, such as `{"foo": "string"}`. In the response of Get Federation Rule, `GET /v1/organizations/federation_rules/{federation_rule_id}`, the object that holds them is called `match`.